A hobbyist is building a board-game rules assistant that looks up rulebooks through several tool calls per question. Her system prompt says "keep it short," and she wants to give the model an actual token figure to work within.

Task budgets fit this goal. They tell Claude how many tokens it has for a whole agentic loop, counting thinking, tool calls, tool results and output. Because the feature is in beta on select models, requests must carry a beta header, and exactly one is required: `task-budgets-2026-03-13`. With the Python SDK on the Claude API, it goes in `betas`:

```python
client = anthropic.Anthropic()

with client.beta.messages.stream(
    model="claude-opus-5-6",
    max_tokens=128000,
    output_config={"task_budget": {"type": "tokens", "total": 30000}},
    messages=[{"role": "user", "content": "Work out how trading is scored."}],
    betas=["task-budgets-2026-03-13"],
) as stream:
    response = stream.get_final_message()
```

Claude Opus 5.6 is a supported model. The budget is advisory, and `total` must be at least 20,000 tokens; smaller values return a 400 error.